Two people at the same architecture firm are setting up workspaces in Claude. Tomás has early sketch notes that he wants to work through with only one partner. Hana maintains the firm's drafting standards and wants every employee to be able to use them.

Both create a Claude project, and because the firm is on a Team plan, each chooses a visibility setting during creation. Enterprise plans offer the same two choices.

Tomás picks "Keep it private," so only he and the members he invites can view or use the project. Hana picks "Share with your broader organization," which lets everyone in the organization view and use hers. That second option works only where administrators have enabled it.